A Claude plugin bundles skills with other components, such as connectors and sub-agents, so a whole toolkit installs at once. In Claude Enterprise, a plugin can't give a member a connector or capability that the member's groups don't include; it works with what is already there. Plugins and skills fall under the same governance posture, meaning the organization's rule for who may create, share, and scale customizations.